**`usage.server_tool_use.code_execution_requests`**

`code_execution_requests` is a field in the Claude Messages API response that reports usage of the code execution tool, which runs code in Anthropic's sandbox. It is nested inside `server_tool_use`, an object within `usage` that sits beside `input_tokens` and `output_tokens`. In the response below, the field has the value 1.

```json
{
  "usage": {
    "input_tokens": 105,
    "output_tokens": 239,
    "server_tool_use": {
      "code_execution_requests": 1
    }
  }
}
```